A server tool's `max_uses` setting applies to one request only. So do `max_tokens` and `server_timeout_minutes`. That scope matters for Resumable Messages, the beta Claude API feature in which a paused turn continues through resuming requests: none of the three settings caps what the whole turn costs. A turn-wide limit comes from summing `usage` in the code that resumes, or from the SDK's limit on resuming requests when the SDK resumes automatically.